A logistics company runs its dispatch agent with workers written in Python, TypeScript and Go. An engineer wants to tune how the agent's saved notes travel between the sandboxes and Anthropic, and cannot tell where those settings belong.

For Claude Managed Agents self-hosted sandboxes (beta), memory-store sync is configured on `EnvironmentWorker`, the SDK class that runs tools and reconciles local memory files with the store. It has two options for this: the sync interval controls how often it reconciles, and delete propagation controls whether local deletions reach the store.

| Language | Where to set them | Interval | Deletes |
|---|---|---|---|
| Python | Constructor or `client.beta.environments.work.worker()` factory | `memory_sync_interval` | `memory_sync_deletions` |
| TypeScript | Options object | `memorySyncIntervalMs` | `memorySyncDeletions` |
| Go | `environments.EnvironmentWorkerOptions` | `MemorySyncInterval` | `MemorySyncDeletions` |

The defaults are a 15 s interval and `"enabled"` deletions, so the engineer sets only the values that should differ.